A Terraform configuration sometimes needs to know where an Anthropic organization's spans are exported and how that export is set up. That information lives in an OpenTelemetry destination, which describes the OTLP/HTTP endpoint receiving deliveries, the request headers attached to each delivery, the contents of the exported spans, and the workspaces included. The public-beta Anthropic Terraform provider, `anthropics/anthropic`, exposes it for reading through the data source called `anthropic_beta_telemetry_destination`.